Adding a slide, changing the running order and making a copy of a slide are all done from the slide thumbnails in Claude Slides. A different need is keeping a slide in the deck while excluding it from the presentation and from a downloaded file. Deleting isn't necessary for that, because the Skip slide option does it.